**Q: We're two founders just starting to build on Claude. Does Anthropic offer startups any help?**

A: Yes, through the Claude Startups Program. It gives founders three things: credits to build on Claude models, community, and resources to support growth. In Anthropic's words, the program "gives founders credits to build on the best models, community, and resources to support growth." Anthropic mentions it on its Problem Solvers page at claude.com/problem-solvers, after the profiles of leaders from Cursor, Legora, Lovable, Replit, Cognition and Genspark, whose companies build on Claude.